**I've run my custom tool locally in Go. How does the output get back to the Managed Agents session?**

Send it as a session event. In the Go SDK's beta namespace, `client.Beta.Sessions.Events.Send` takes the session ID and an `Events` slice, and you fill the `OfUserCustomToolResult` variant with the ID of the call and the content:

```go
_, err = client.Beta.Sessions.Events.Send(ctx, session.ID, anthropic.BetaSessionEventSendParams{
    Events: []anthropic.BetaManagedAgentsEventParamsUnion{{
        OfUserCustomToolResult: &anthropic.BetaManagedAgentsUserCustomToolResultEventParams{
            CustomToolUseID: "sevt_abc123", // ID of the agent.custom_tool_use event
            Content: []anthropic.BetaManagedAgentsUserCustomToolResultEventParamsContentUnion{{
                OfText: &anthropic.BetaManagedAgentsTextBlockParam{Text: "All 42 tests passed."},
            }},
        },
    }},
})
if err != nil {
    panic(err)
}
```

Check the `evaluated_permission` of the `agent.custom_tool_use` event beforehand: an `ask` needs confirmation before the tool runs, and a `deny` is never run or answered.